The `Origin` header, which browsers add to requests, stays on a request that a back end forwards unchanged to the Claude API. The API then treats the request as coming from a browser, so the `anthropic-dangerous-direct-browser-access` header rule applies, along with any settings that block browser requests. A back end that passes on requests starting in a browser should create a new Claude API request for each one.